# Questions Teams Ask Before Letting Claude Edit Their App in a Hillclimb

The `/claude-api hillclimb` workflow improves a Claude-powered app against a fixed eval: run it, read the failures, change something, run it again. These questions come up when a team settles what may be changed.

**Is the system prompt the only thing that can be edited?**
No. The system prompt is one lever among several. The others are a skill or instruction file that the agent reads, tool descriptions, model choice or API parameters (`effort`, `thinking`, `max_tokens`), and the agent loop or harness code itself. A team can also open all of them at once and ask for whatever moves the target.

**If we open everything, do we still need to list exclusions?**
Yes. "Whatever moves the target" is an acceptable scope, but the off-limits question gets asked anyway, because nearly every app has something that must stay put. Typical cases are a compliance disclaimer, a tone requirement, or a tool that a contract requires.

**Can an excluded item be edited when the change would clearly help the score?**
It cannot. The off-limits list is a hard constraint. It covers the parts of the prompt or code to leave alone even when editing them looks beneficial.

**Our goal is faster responses, not a higher score. Does that change the scoping?**
It changes what must be stated outright. When the target is latency or cost, the biggest levers are usually the choice of model and the API parameters: `effort`, `max_tokens` and caching. Each should be explicitly declared in or out of scope before the first round.

**What happens to the answer?**
It is recorded, and it defines what gets edited in every round.